**We wrote our own set of deep-research questions. How much of the cookbook harness do we have to rebuild to evaluate Claude on them?**

Very little, because the agent loop doesn't change. Porting the Claude Cookbook's agentic search harness (Python, Messages API) to a custom benchmark takes three things. First is a dataset of rows shaped as `[{problem, answer, answer_type}]`, holding the question, the gold answer and the type of answer. Second is a few config lines. Third is a grader function. The notebook offers two graders as models: `grade_response`, which computes F1 for set-valued answers as in DeepSearchQA, and `grade_browsecomp`, a single-letter judge for single-answer questions as in BrowseComp. Each question's `problem` text goes to the same `sample()` function that runs the search agent.